The Claude Cookbooks (GitHub repository anthropics/claude-cookbooks) welcome contributions from the developer community. Submitting an idea, fixing a typo, adding a new guide and improving an existing guide all count. The README asks contributors to review the existing issues and pull requests before contributing, so that effort is not duplicated. Ideas for new examples or guides belong on the issues page.